**Q: I found an old Ruby snippet that uses `Vertex::Client` and `Bedrock::Client`. Are those still the right class names?**

No. Version 0.1.0-beta.7 of the Anthropic Ruby SDK, released on 2025-05-15, renamed both classes and marked the rename as a breaking change:

- `Vertex::Client` became `VertexClient`.
- `Bedrock::Client` became `BedrockClient`.

Your snippet was written for a prerelease earlier than 0.1.0-beta.7. When you move it to 0.1.0-beta.7 or a later version, replace `Vertex::Client` with `VertexClient` for Vertex and `Bedrock::Client` with `BedrockClient` for Amazon Bedrock. The rename happened before 1.1.0 (2025-05-22), so 1.1.0 and the releases after it come after the change.